Sequenzy is a plugin listed in the Claude marketplace on claude.com. Its maker is the company of the same name, Sequenzy, and the listing carries the label "Anthropic verified." The plugin's stated purpose is to let a user run Sequenzy email marketing from Claude, so that email marketing work on Sequenzy is carried out through Claude.